**Older Claude Desktop versions can export Cowork content**

Prompt text, Claude's responses, or tool inputs can show up in an OpenTelemetry collector even though nobody turned on content capture for Claude Cowork. Some older Claude Desktop versions behave this way whenever the content capture policy has been left unset, and updating them switches their events to metadata only. A Team or Enterprise admin who wants the content off sooner can, on versions that support the policy, give the `otlpContentCapture` device policy an empty list, typed as the two characters `[]`.